pyvar-regulatory is the skill included in Pyvar Regulatory, a plugin listed in the Claude marketplace. It appears under "What's included" on the plugin's page, labeled as a Skill. The listing says that the skill runs pyvar's 30 regulatory-capital functions and that it does so on the live pyvar.com API. The skill's name is the lowercase, hyphenated form of the plugin's name.